# Design note: hooks, git state and credentials in the security-guidance plugin

The security-guidance plugin for Claude Code reviews Claude's code changes for vulnerabilities, and it is built entirely from hooks, the mechanism that runs your own code at set points in Claude's loop. Looking at which hook does what explains two of the conditions under which a review is skipped.

| Hook event | Job in the plugin |
| :- | :- |
| `SessionStart` | Bootstraps the Python environment |
| `UserPromptSubmit` | Records the working-tree baseline for the end-of-turn diff |
| `PostToolUse` on `Edit`, `Write`, `NotebookEdit` | Per-edit pattern match |
| `Stop` | End-of-turn diff review, in the background |
| `PostToolUse` on `Bash`, filtered to `git commit` and `git push` | Commit and push review, in the background |

**Dependency on git.** The end-of-turn review and the commit review both diff against git state. In a folder that is not a repository they lack that state, so both skip silently. The per-edit pattern check needs no repository and works anywhere.

**Dependency on a model.** Those same two reviews call a model, while the pattern check makes no model call. A session that has neither Anthropic authentication nor a configured third-party provider therefore loses the model-backed reviews and keeps only the per-edit check.

**Reusing the design.** These lifecycle points are open to any developer. With Claude Code hooks you can attach your own checks to the same events the plugin uses. The plugin's source, at https://github.com/anthropics/claude-plugins-official/tree/main/plugins/security-guidance, is a working example of making a separate model call from a hook and passing the result back into the session.